**Q: I thought a single MCP tool call had to pick one: multi round-trip requests or tasks. Can it really do both?**

It can, one after the other. SEP-2663, the MCP Tasks Extension proposal created 2026-04-27, allows a `tools/call` that supports both Multi Round-Trip Requests (MRTR, SEP-2322) and the Tasks Extension to use them in sequence:

1. One or more `InputRequiredResult` exchanges collect input from the client synchronously.
2. A `CreateTaskResult` then hands the work off to asynchronous execution, and the client polls for the eventual result.

Servers that combine the two SHOULD finish all MRTR exchanges before returning `CreateTaskResult`. This describes the proposal at Final status, which is preserved as a historical record and does not reflect later changes to the MCP specification.